**Allowing or blocking requests in Claude Tag sessions**

Requests made in the sessions that can use a given Claude Tag Bundle can be allowed or blocked by posting a new entry to that Bundle's `domains` collection. Some traffic falls outside such an entry when the environment is hosted by Anthropic: Claude's fetch tool is not affected, nor are Git operations and API requests on GitHub. The beta organization endpoint of the Claude API that adds these entries is Create Bundle Domain:

```
POST /v1/organizations/claude_tag/bundles/{bundle_id}/domains
```